`autoModeClassifierModel` ("Auto mode classifier model") is a string key in Claude Desktop on 3P's managed configuration, available since version 5.11492.0. It names the model that Claude Code's built-in safety check uses until Anthropic ends that check. When the key is unset, Claude Code chooses the model. Once the built-in check has ended, up-to-date versions of the app no longer use this model to review actions, so the setting should be removed then, once everyone has updated.